`refresh.token_endpoint_auth` in a Claude Managed Agents (beta) `mcp_oauth` vault credential states how the OAuth client authenticates at the token endpoint during refresh. It is a discriminated union, meaning that its `type` value selects the shape:

```
{type: "none"}
{type: "client_secret_basic", client_secret: "..."}
{type: "client_secret_post", client_secret: "..."}
```

Use `none` for a public client with no secret. A confidential client uses `client_secret_basic` to send the secret via HTTP Basic auth, or `client_secret_post` to send it in the request body.